# Questions a new team asks when its first Claude API calls are refused

**Our API key works, yet one operation comes back as 403. What does that mean?**

HTTP 403 Forbidden carries the error type `permission_error`. Its usual meaning is that the organization or workspace behind the credential is not allowed to perform that operation. Open the Console and review the organization's access and the workspace settings.

**We have access to the model. Why would a request for it still get a 403?**

An access requirement can stand in the way even for a model the organization can otherwise use. Region restrictions and identity verification are two examples. Read the error message in this case, because it states what to do.

**If our organization has no access to a model, will we see a 403?**

Normally not. The Claude API answers a request for a model the organization cannot use with 404 `not_found_error`. Teams that alert only on 403 to detect missing model access will overlook most of those failures.

**What about a beta feature we were never enabled for?**

That is a 400 `invalid_request_error`. An `anthropic-beta` header value that is not enabled for the organization is treated as a bad request, with the same message as a value that does not exist.

**How do we find out which models we may call?**

Send `GET /v1/models`, which lists the models available to the organization. In requests, copy the exact model ID from the models documentation, or use an alias such as `claude-opus-5-6`.